A learner who wants one course that runs from basic API work through to agents can take "Claude with Amazon Bedrock" on Claude Academy. An introductory overview of Claude models comes first. The modules then move through Working with the API, Prompt evaluations and Prompt engineering, continue with Tool use and Retrieval Augmented Generation, and finish with Features of Claude, Model Context Protocol and Agents. A final assessment comes after the last of these modules.